Having Claude Opus 5.5 do the planning while Claude Sonnet 5.5 carries out the work is a form of orchestration that Anthropic presents as a way to bring down cost per task. Two other methods accompany it: adjusting effort levels and using prompt caching. All three are taught by Anthropic's Applied AI team in the on-demand webinar "Building with the Claude 5.5 Family: Choosing the Right Model and Getting More from Every Token."